**Q: Lots of clients connect to my MCP server. How do I stop one from reading another's background task results?**

Scope each task ID to whoever created it. SEP-1686, the Model Context Protocol Tasks proposal created 2025-10-20, gives receivers (the side executing tasks, here your server) three SHOULD-level measures against unauthorized access:

1. Bind tasks to the session that created them, if sessions are supported.
2. Bind tasks to the authentication context, if authentication is used.
3. Reject `tasks/get`, `tasks/list` or `tasks/result` requests for tasks from different sessions or auth contexts.

With these checks in place, knowing a task ID from another session or auth context isn't enough to get its status or result. SEP-1686 preserves the experimental feature from the `2025-11-25` specification, and the current MCP specification is authoritative.